# Choosing the Right Delete File Request for Your Platform

Delete File, a Files API endpoint in the Claude API's beta reference, has curl forms for four platforms. All four use `-X DELETE`, send `anthropic-version: 2026-10-21` and end in `/v1/files/$FILE_ID`. They differ in host and credentials.

**If you call the Claude API directly,** send your API key as a bearer token:

```bash
curl https://api.anthropic.com/v1/files/$FILE_ID \
    -X DELETE \
    -H 'anthropic-version: 2026-10-21' \
    -H "Authorization: Bearer $ANTHROPIC_API_KEY"
```

**If you use Claude Platform on AWS,** sign the request with AWS SigV4 (Signature Version 4) and name the workspace in a header:

```bash
curl https://aws-external-anthropic.$AWS_REGION.api.aws/v1/files/$FILE_ID \
    -X DELETE \
    -H 'anthropic-version: 2026-10-21' \
    --aws-sigv4 "aws:amz:$AWS_REGION:aws-external-anthropic" \
    --user "$AWS_ACCESS_KEY_ID:$AWS_SECRET_ACCESS_KEY" \
    -H "x-amz-security-token: $AWS_SESSION_TOKEN" \
    -H "anthropic-workspace-id: $ANTHROPIC_AWS_WORKSPACE_ID"
```

**If you use Google Cloud (Anthropic managed),** write the project and workspace into the URL and take the bearer token from gcloud:

```bash
curl https://claude.googleapis.com/v1/projects/$ANTHROPIC_GOOGLE_CLOUD_PROJECT/locations/global/workspaces/$ANTHROPIC_GOOGLE_CLOUD_WORKSPACE_ID/invoke/v1/files/$FILE_ID \
    -X DELETE \
    -H 'anthropic-version: 2026-10-21' \
    -H "Authorization: Bearer $(gcloud auth application-default print-access-token)"
```

**If you use Microsoft Foundry,** put the resource name in the host and the key in an `api-key` header:

```bash
curl https://$ANTHROPIC_FOUNDRY_RESOURCE.services.ai.azure.com/anthropic/v1/files/$FILE_ID \
    -X DELETE \
    -H 'anthropic-version: 2026-10-21' \
    -H "api-key: $ANTHROPIC_FOUNDRY_API_KEY"
```

Two contrasts help in picking the correct form. A bearer token appears only in the Claude API and Google Cloud requests, and it comes from a different place in each: an API key variable in the first and a gcloud command in the second. A workspace ID appears only in the AWS and Google Cloud requests, as a header on AWS and as a URL segment on Google Cloud. The Claude API and Microsoft Foundry examples name no workspace at all.